A build engineer launches Claude Code through a wrapper script that a former teammate wrote. Started directly, Claude Code has all the plugins from his claude.ai account. Started through the script, it has none of them, though he is signed in with `/login` both times.

The launch options in the wrapper deserve a look. Plugins synced from claude.ai, identified as `<name>@synced`, don't sync or load in these terminal sessions:

* a session in bare mode
* a session started with `--safe-mode`
* a session started with a `--setting-sources` list that omits `user`

His script passes `--setting-sources project`, which leaves `user` out. Adding it removes that obstacle:

```
claude --setting-sources user,project
```

He also needs to confirm that the script uses neither bare mode nor `--safe-mode`. Terminal sync itself requires Claude Code v2.1.273 or later.